The Denodo MCP Connector is an extension listed in the Claude marketplace. It connects Claude Desktop to a Denodo Virtual DataPort database via MCP, and its listing says this enables AI-powered querying of Denodo Virtual DataPort databases. The link runs through a Denodo MCP Server, which has to be running already for the extension to work.